**Q: We already use the Claude SDK everywhere, and I'd love to configure "try another model if refused" once instead of writing retry loops. Is there something for that?**

Client-side fallback is the fit. It's meant for developers who use the SDK and want a single setting on the client that retries a refusal (a response with `stop_reason` set to `refusal`) on another model.

Know the trade-offs before adopting it. Client-side fallback is in beta, and each retry goes out as another request. If you'd rather have the retry happen within one request, look at server-side fallback, where the Claude API does the retrying. That option is also in beta and accepts only permitted models. For custom logic, you'd write the retry yourself.